"Just tell me if this allocation is bad," an advisor types after seeing that a household's equity weight has moved away from its target. The portfolio-rebalance-review skill in the Claude for Financial Advisors plugin is written so that the answer comes in different terms. The skill takes no suitability position. It instructs Claude to frame each drift, risk and concentration figure strictly as within or outside its reference, such as a band in the investment policy statement, and never as good or bad. The rule also covers the prose around the numbers: the Executive Summary, the notes and the chat reply describe and never characterize. The Executive Summary is still required to say what matters most, so the advisor gets the priorities. Under the plugin's design, the advisor exercises judgment, makes the recommendation and gives the advice.